# Which Claude apps gateway log answers which question

A Claude apps gateway writes operational log lines and JSON audit events to stderr. These questions and answers map common investigations to the right one.

**Which claims is my identity provider sending?**
Set `CLAUDE_GATEWAY_LOG_LEVEL=debug`. Each sign-in and refresh then logs the claim names found in the id_token. If `userinfo_fallback` filled in claims from the userinfo endpoint, those names appear as well. Values are never part of these lines, so `email_claim` and `groups_claim` can be diagnosed without logging PII.

**What program made this developer's requests?**
Open the developer's `inference` audit events and look at `user_agent`, with Claude Code v2.1.340 or later on the gateway server. A value starting with `claude-cli/` or containing `Claude/` is what Claude Code and Claude Desktop send. Anything else indicates another program using the developer's gateway token.

**Does a normal `user_agent` prove it was Claude Code?**
No. The gateway can't verify which program is signing in, and a program may copy the value. Two more fields in the same events help. One is `client_ip`, where an address unusual for that developer is a signal. The other is `request_id_from_client`, where `true` is a signal, since the gateway creates the request ID for Claude Code and Claude Desktop traffic.

**How many requests can a replica send upstream at once?**
The startup line containing `upstream requests:` states the limit in effect.

**Is a replica over that limit right now?**
Look for a warning containing `client requests are open`. A replica repeats it at most once a minute for as long as its open requests exceed the limit.